**Content versus configuration in the prefix check**

A thinking block from a Claude model with preserved thinking, such as Claude Fable 5.1 or Claude Opus 5.6, records a fingerprint of the content that came before it. When the block returns in a later request to one of those models, the Claude API's prefix check compares three things only: `system`, `tools` and the messages. Several kinds of difference fall outside that comparison, each for its own reason.

Request parameters are outside it. Between turns, an application may alter `model`, `effort`, `max_tokens`, `tool_choice`, `metadata`, `thinking.display` or other parameters, and none of these counts as a change.

Serialization is outside it too. The API parses the JSON before comparing, so whitespace and key order are irrelevant.

Cache markers are instructions about where to cache. Claude doesn't read `cache_control` as content, and the check skips it.

Deferred tools are excluded conditionally. A tool defined with `defer_loading: true` enters Claude's context only once something refers to it, so it doesn't count while nothing has.

The system prompt is the contrasting case, and this makes it the way to fail the check on purpose. Start from a conversation containing a thinking block from a model where a failure can give either a 400 error or no error: Claude Fable 5.1, Claude Opus 5.5, Claude Sonnet 5.5 or Claude Haiku 5.5. Add a `system` prompt, or edit the existing one. Send the result to the same model with the beta header `thinking-binding-controls-2026-08-01`, leaving `prefix_mismatch_behavior` (the setting that chooses how a failure is handled) unset. The response reveals which case that one request got. Raising `max_tokens` or reordering JSON keys would reveal nothing, because no block would fail.